**Risk detection reports on what happened. What acts up front?**

*I get that it reviews sessions on self-hosted Claude Managed Agents, but I'd like limits in place before the agent does anything.*

Pair it with the controls that restrict the agent directly. Three work alongside risk detection:

- **Permission policies** decide each tool call before it runs.
- **Credential vaults** keep credentials out of the agent's prompt and sandbox.
- The **egress gateway** limits the hosts that sandboxes can reach.

Risk detection adds a review on top: Claude looks at what the agent did in its sessions and reports risky behavior. That review can surface cases where a policy allowed a tool call that the agent then used in a risky way.